After creating a user profile for an end customer, a platform confirms approval before sending any of their Enterprise Frontier Safeguards (EFS, in beta) requests on Claude Models on Google Cloud (Google managed). The Python SDK fetches the profile using its stored `uprof_` ID:

```python
client = anthropic.Anthropic()
profile = client.user_profiles.retrieve("uprof_011CZkZCu8hGbp5mYRQgUmz9")
print(profile.programs)
```

Requests can start on `active`. On `pending`, the platform looks again later, while `rejected` rules out EFS for that end customer. These values appear in `programs.efs.status`, which the C# and Go SDKs spell `Programs.Efs.Status`.